**I don't want Claude fixing every code review finding blindly. How can I judge each one against the actual code and decide?**

Use **Walk through in changes**. When you run `/code-review` in a local, SSH, or WSL session in the Code tab of Claude Desktop, the findings come back on a **Code review** card, and that button on the card opens the diff view, the file-by-file display of the modifications. From there you move through the findings individually.

A finding that falls within the current diff is shown right at the line it refers to. At that spot you have two choices: click **Fix this one** to act on it, or dismiss it. The card's other button, **Apply fixes**, asks Claude to fix the findings still open.